# Lab: a museum assistant with known facts and a live lookup (Python SDK)

In this lab, a visitor asks what an exhibition shows and when it is open. The description is pre-fetched and travels with the question. The hours are missing, so a custom tool supplies them, and `claude-opus-5-6` cites both sources through the Claude Messages API.

```python
from anthropic.types import (
    SearchResultBlockParam, TextBlockParam,
    ToolResultBlockParam, ToolUseBlockParam,
)

client = Anthropic()

knowledge_base_tool = {
    "name": "search_knowledge_base",
    "description": "Search the museum knowledge base",
    "input_schema": {
        "type": "object",
        "properties": {"query": {"type": "string", "description": "The search query"}},
        "required": ["query"],
    },
}

def result(source, title, text):
    return SearchResultBlockParam(
        type="search_result", source=source, title=title,
        content=[TextBlockParam(type="text", text=text)],
        citations={"enabled": True},
    )

response = client.messages.create(
    model="claude-opus-5-6",
    max_tokens=1024,
    tools=[knowledge_base_tool],
    messages=[
        {"role": "user", "content": [
            result("https://example.com/maps", "Sea Charts",
                   "Sea Charts shows hand-drawn coastal maps."),
            TextBlockParam(type="text",
                           text="What is Sea Charts, and when is it open?"),
        ]},
        {"role": "assistant", "content": [
            ToolUseBlockParam(type="tool_use",
                              id="toolu_01A09q90qw90lq917835lq9",
                              name="search_knowledge_base",
                              input={"query": "Sea Charts opening hours"}),
        ]},
        {"role": "user", "content": [
            ToolResultBlockParam(
                type="tool_result",
                tool_use_id="toolu_01A09q90qw90lq917835lq9",
                content=[result("https://example.com/hours", "Opening Hours",
                                "Sea Charts is open Tuesday to Sunday.")],
            ),
        ]},
    ],
)
```

**Observations**

1. One helper builds both results, because a `search_result` block has the same fields in a user message and in a tool result.
2. The third message uses the `user` role, and its `tool_use_id` repeats the `id` from the assistant's `tool_use` block.
3. All four block types come from `anthropic.types`.

**Experiments that should fail**

- Change `citations` to `{"enabled": False}` for one result only. Citation settings must agree across the request, so this produces an error.
- Append a `TextBlockParam` next to the search result inside the `ToolResultBlockParam`. A tool result that holds a `search_result` may hold nothing else, and the request returns a validation error.